**Can another organization redeem my Claude fallback credit token?**

*We have two organizations on the Claude API. I assumed the credit token from a refusal was like a voucher that anyone holding it could use, so our failover path retries under the second org's credentials. It keeps failing.*

The token doesn't work like a transferable voucher. Fallback credit (beta) covers retrying a refused request on another model without paying twice to cache the conversation, and a retry from another organization gets this 400 `invalid_request_error`:

```text
fallback_credit_token: does not belong to this organization
```

To fix it, send the retry with the same credentials that the refused request used. Your failover path can switch to a permitted fallback model, but it should keep the original credentials.